# Version notes: managed settings messages in Claude Code

Error text quoted from an older Claude Code install may not match current behavior. Three version boundaries affect messages about managed settings, the policies an organization deploys to its machines.

| Boundary | Behavior before that version |
| :- | :- |
| v2.1.285 | Only sessions signed in with claude.ai or Claude Console credentials exited with `Unable to read managed policy settings.` A read that the operating system denied caused the exit too. |
| v2.1.300 | A `-p` run reported unloadable managed hook entries under `Managed settings failed to load; policies from the failed source are NOT in effect:` |
| v2.1.321 | `plutil did not finish converting it` on the `Detail:` line could mean that reading a valid profile had timed out. |

From v2.1.300, the hook case has its own header, `Managed settings contain invalid entries, including PreToolUse/PermissionRequest hooks that are NOT loaded; fix or remove each entry:`. Each line beneath it follows the pattern `<source> (<field>): <message>`, with the field shown when there is one. Problems reported there include an unknown hook `type` and a hook declared outside the `hooks` key.

The v2.1.321 boundary is a reason to update. That version and later ones state the cause and make a second read of the profile after a timeout. Timeouts can still reach the user: a Mac with a valid managed preferences profile can show `plutil timed out after 5 seconds`. When the message says `Reading them timed out` or `The read did not finish`, try again, and involve your administrator if it recurs.